**Q: My Windows colleagues have to map our file share to a drive letter for Claude Desktop on 3P. I'm on a Mac, where the share shows up under `/Volumes/`. How is it handled for me?**

On macOS, Claude Desktop on third-party (3P) treats network mounts under `/Volumes/` as local folders. A share mounted at a path such as `/Volumes/Shared/Projects` can therefore be attached as a workspace folder, which is a folder the agent can read, create and modify files in during a session. The drive-letter mapping that your colleagues do is a Windows requirement.

If your administrator has set `allowedWorkspaceFolders` in the managed configuration, you can attach only folders that sit inside one of the listed roots.